**Rubocop and manual style points in anthropic-sdk-ruby**

Rubocop, the linter used in anthropic-sdk-ruby, settles most formatting. The repository's CLAUDE.md lists the points that recur for manual attention:

- double quotes unless the string contains them (`'{"a": 1}'` beats escapes, in YARD examples too)
- parentheses on calls with arguments inside methods and blocks
- `alias_method`
- bracketed symbol arrays
- `_1`/`_2` block params
- a deliberate `Type === value` fenced with `rubocop:disable Style/CaseEquality`, so that autocorrect does not turn it into `is_a?`